The Hooks dialog joined the command menu of the Claude Code VS Code extension in version 2.1.269, released on September 11, 2026. It was built for viewing hooks and for adding, editing, or removing them in three places: user settings, project settings, and local settings. Three kinds of hooks stayed read-only in the dialog, namely managed hooks, plugin hooks, and session hooks.